**Questions about pricing an eval run on Claude**

*Which tokens count toward one case?*
Input plus output for the app's own calls, as measured in the rows from a pilot (a small trial run of the eval). A model-graded eval adds the judge model's input and output.

*Is the average per case enough?*
No. Give `min / median / max` per case so that the spread is visible and not hidden behind a mean.

*Our app calls Claude through Bedrock. Can we use Claude API list prices?*
First-party prices apply to first-party use only. An app on Bedrock, Vertex or another provider is costed from that provider's rate card. The dollar figure for a full run is tokens multiplied by the per-token prices of whichever provider the app uses.

*Can cached tokens be ignored?*
Every field in `usage` gets a price. Base input and output tokens use the model's listed rate. Cache writes cost 1.25× the input price. Cache reads have their own rate, which differs by model, so look it up for the model under test.

*What should the finished estimate contain?*
The formula as well as the total, because a visible formula lets a reader inspect the assumptions. State the pilot's median input and output tokens with their range, and the model's prices in $/MTok (dollars per million tokens). Those yield a cost per case, C. Then write:

```
full run = N cases × R reps × C
```

Here R is the number of repetitions of each case. Follow the result with a low-to-high range and the expected duration in minutes.